**Could someone paste a minimal Python example? English question goes in, French answer comes out.**

This uses Anthropic's Python SDK, the Messages API and Claude Opus 5.6:

```python
import anthropic

client = anthropic.Anthropic()

message = client.messages.create(
    model="claude-opus-5-6",
    max_tokens=1024,
    system="Always respond in French, regardless of the language the user writes in.",
    messages=[{"role": "user", "content": "How do I reset my password?"}],
)

print(message.content)
```

The `system` argument carries the language rule. Its second half, "regardless of the language the user writes in," covers your case, where the password question arrives in English. Without a stated language, Claude would infer the response language from the conversation. The final line prints the content of Claude's reply.